**Q: Minimum Claude Code version for skills from MCP servers?**

There are two thresholds, depending on where the skills come from. Skills provided by MCP (Model Context Protocol) servers require Claude Code v2.1.331 or later. Skills from claude.ai connectors need a newer release, v2.1.347 or later. A copy of Claude Code on a version from v2.1.331 up to, but not including, v2.1.347 therefore meets the requirement for other servers but not for connectors. The version isn't the only condition. The managed setting `disableDirectMcpSkills` governs servers other than connectors, and an Owner's **Skills over MCP** switch in **Organization settings > Connectors** governs connectors.